A much larger bill for only slightly better results is what most workloads get when Claude Opus 4.7 runs with `output_config.effort` set to `max`. Overthinking is a second risk, seen on some tasks that produce structured output or that don't depend heavily on intelligence. For those reasons, this value of the Messages API's token-spending control is best kept for frontier problems and left out of routine Claude Opus 4.7 work.